A gym owner checks messages between classes. She wants her weekly numbers and the overall health of the business in one read, without piecing together separate notes.

The report-pack skill in Anthropic's Small Business plugin tells Claude to deliver a single message in a fixed order:

1. The pack summary, from the `report-builder` skill.
2. The pulse, which is the context snapshot from the `business-pulse` skill, in two or three lines.
3. The workbook.

Sending two separate deliverables is forbidden. The skill's reasoning is that a pack and a pulse arriving apart are two things to read, while together they are one briefing. In its own example, Ray Okonkwo at Okonkwo Mechanical reads his Monday pack and the pulse under it in ninety seconds.